**My eval mixes trivially easy prompts with brutal ones, so the score intervals are huge. Which hillclimb statistic should I trust to tell if my change helped?**

Use the `PairedDelta`. A `SplitScore` in hillclimb's `state.json` (schema v2) gives a variant's score with an optional CI, and comparing two of those unpaired intervals leaves the spread between easy and hard cases in the picture. `PairedDelta` instead subtracts the reference's mean from the variant's mean case by case and builds its CI over those differences, so between-case variance cancels out. That makes it the more powerful test. Two variants' unpaired CIs can overlap while the paired delta is clearly non-zero, and its `significant` flag is true when the paired CI excludes zero.